**`POST /v1/user_profiles` under SDK retries (Python)**

`POST /v1/user_profiles` creates the record for one end customer on the Claude API. The SDK can retry a call that times out, so a single create can leave two profiles behind.

```python
profile = client.user_profiles.create(
    access_type="passthrough",
    external_user_details={"reference_id": "cust-8f2a1c", "country": "US"},
)
print(profile.id)
```

Treat `profile.id` from the response as the only ID to store and send. The extra profile does no harm, and deleting it is allowed.